**Ticket-style commits from a TypeScript agent**

Chen's mobile team requires commit messages that hold a ticket ID, a summary and nothing else. He was stripping extra lines with a script after his TypeScript Claude Agent SDK agent committed.

He can configure this in `query()`. The `claude_code` preset with `append` adds his rule to Claude Code's prompt. Empty `attribution` strings remove the `Co-Authored-By` trailer and pull request footer, and `includeGitInstructions: false` keeps Claude Code's own commit workflow instructions from competing.

```typescript
import { query } from "@anthropic-ai/claude-agent-sdk";

for await (const message of query({
  prompt: "Commit the staged changes for ticket PROJ-142",
  options: {
    systemPrompt: {
      type: "preset",
      preset: "claude_code",
      append: "Write commit messages as: <ticket id>: <summary>. Add no trailers."
    },
    settings: {
      includeGitInstructions: false,
      attribution: { commit: "", pr: "" }
    },
    allowedTools: ["Bash(git commit *)"]
  }
})) {
  if (message.type === "result") console.log(message.subtype);
}
```

After a run in a repository with staged changes, `git log -1` shows a message without a `Co-Authored-By` trailer.